# Questions and answers: Slack guests and Claude Tag in a group DM

A Slack group DM is a direct message among several people, and one of them may be a Slack guest. A guest affects Claude Tag there in several ways.

**Why did Claude say "Claude doesn't respond in channels that include guests." when this is a group DM?**
The group DM includes a Slack guest, and your admin's guest setting keeps Claude from replying. You can start a group DM without the guest, or raise the guest setting with your admin.

**How does a group DM get set to mention-only replies?**
Someone mentions Claude at the top level with a request like this:

```text
@Claude only reply here when someone mentions you.
```

Claude posts a card with **Confirm** and **Cancel** buttons in the thread under that message. Selecting **Confirm** within 30 minutes makes the change, which applies to everyone in the group DM.

**Can a guest select Confirm?**
No. Confirming requires a connected Claude account in the organization, and the person can't be a Slack guest.

**Can a guest's presence block the change even if a member would confirm it?**
Yes, when the guest is in the group DM and Claude runs there with channel-only access. Claude can't switch to mention-only replies in that case.

**We have no guest, and Claude still can't make the change. What else stops it?**
An admin may have set **Channel member edits** to **Block** for the workspace or the organization. That setting also prevents the switch.